**Six host settings that apply without the OpenSSH client connecting**

Hostname, port, user, identity file, SSH agent and `ProxyCommand` are the settings that Claude Desktop takes from a host's `~/.ssh/config` entry when the device's OpenSSH client isn't the one connecting. A custom port or a different login user written in that entry is still honored for the SSH remote session. The client at work in this case is Claude Desktop's built-in SSH client, which the app also calls the built-in library and which an administrator selects by setting `sshTransport` to `builtin`.